Before signing up for anything, Darnell, a high school chemistry teacher in Ohio, wants to check whether his password manager setup will work with an AI assistant that signs in to sites for him. His household shares a family plan, and he keeps his own logins in a separate area that is his alone.

The 1Password connector for Claude Duet names the setups it works with. The account must be a US 1Password Individual or Family account on 1Password.com. The logins must be in the user's Personal or Private vault, a vault being the place in 1Password where logins are kept.

Darnell has two things to confirm: that his plan is a US 1Password Family account on 1Password.com, and that the logins he wants Claude Duet to request are saved in his Personal or Private vault.